Take a Claude Managed Agents session whose primary model is Claude Opus 4.8 and whose subagent runs Claude Sonnet 5. Mid-session system context passes the model check there, even though Claude Sonnet 5 is unsupported, because subagent models are ignored. The added context reaches just the primary thread, so the primary model is the only one examined. The event that behaves this way is `system.message`.